# Decision guide: running the cookbook research agent on Modal past a demo

Anthropic's claude-cookbooks repository hosts its research agent on Modal inside a `modal.Sandbox`, with session transcripts stored on a `modal.Volume`. Three questions determine whether the default setup needs changes.

**Will the deployment live longer than a demo?**
If so, add monitoring. According to the cookbook's Modal guide, Modal does not probe the agent's liveness endpoint, `GET /health`. A sandbox keeps running until the `timeout=` given to `Sandbox.create` runs out, whatever state the server inside is in. A crashed server therefore leaves a sandbox that is still up while every request fails, and this lasts until the timeout reaps it. The advised remedy is to aim one's own monitoring at `/health` and recreate the sandbox once the endpoint stops answering.

**Are many sandboxes writing many sessions at once, and are writes going missing?**
If both are true, change the storage. The guide warns that `modal.Volume` has explicit commit semantics, and for this situation it recommends a `SessionStore` backed by Modal `Dict` or by an external store. The cookbook's Tier 3 deployment, on Kubernetes, uses that same approach. The recommendation is tied to seeing lost writes under concurrent load, and the volume is the default.

**Is the deployment no longer needed?**
Then remove it so that idle resources are not billed:

```bash
python hosting/modal/teardown.py
```

The script stops the sandboxes and also removes the volume, which is where the default setup keeps session transcripts.